**Many integrations, little room lost**

Elena connects Claude Code to a dozen services but uses only two or three on a given day. Worried that descriptions of all those tools crowd the session's working memory, she has been removing servers in the morning and adding them back when needed.

MCP Tool Search in Claude Code addresses that worry. It is a context-saving mechanism for MCP (Model Context Protocol) servers, the programs that give Claude extra tools. It defers tool schemas until they are needed. At startup, only the tool names and the server instructions load. When Claude decides to use a specific tool, it fetches that tool's full schema on demand.

As a result, idle MCP servers don't consume much of the context window. Elena can run `/context` to see what is using space in her session.